Before a design review, a software architect at a retail company has to decide how his developers will use an AI coding assistant on Google Cloud. He is unsure which features will be there on that platform, and he does not want to plan around a guess.

The on-demand webinar "Ship Code Faster with Claude Code on Vertex AI," listed on Anthropic's claude.com site, names this among its goals. It aims to give clarity on feature availability between Claude Code and Vertex AI, "so you can make architecture decisions without ambiguity." Two further aims bear on his review. One is to explain Claude Code's core capabilities and how they map to real development workflows, which he can compare with the way his teams work. The other is to help viewers apply best practices for building with Claude Code on Google Cloud.